**Q: We pass a fast mode flag to Claude Code on Google Cloud, but it never did anything with Opus 5.5. So it's harmless to leave in, right?**

Not since Claude Code 2.1.354. On Google Cloud's Agent Platform, Claude Opus 5.5 ignored this setting when it was passed in `--settings`:

```json
"fastMode": true
```

Version 2.1.354 changed it to run Claude Opus 5.6 fast there, at double the price. This applies in the `global`, `us` and `eu` regions, and runs with `-p` show no notice of it. Remove the setting if you don't want to pay the doubled price.

The same release also changed the `/fast` command in the terminal on Google Cloud's Agent Platform: it switches to Opus 5.6 where that model can run fast.